`managed-agents-2026-04-01` is the beta name passed in `betas:` when a Ruby program lists the files of a Claude Managed Agents session. It accompanies `scope_id:`, which holds the session ID, on `client.beta.files.list`. Given the two arguments together, the call returns the files that belong to that session, and they are read from `.data`.

```ruby
files = client.beta.files.list(scope_id: "sesn_abc123", betas: ["managed-agents-2026-04-01"])
```

In this example `"sesn_abc123"` stands for the ID of the session in question.